What happens to a schedule when one of its dependencies goes away? On a self-hosted Claude Managed Agents server, the answer depends on which dependency it was. A missing or archived vault or environment, or an MCP server host that's blocked, puts the scheduled deployment in the paused state. Archiving the agent goes further, because the server then moves the scheduled deployment to the archived state.